**Keeping a chosen Sonnet model as the default on Google Cloud**

Although Claude Code's unpinned primary model on Google Cloud's Agent Platform (previously called Vertex AI) is `claude-opus-5-6`, some deployments keep a Sonnet model of their choosing as the default. Two conditions must hold for this: no value is given to `ANTHROPIC_DEFAULT_OPUS_MODEL`, and `enforceAvailableModels`, the model allowlist enforcement setting, is off. Under those conditions, the default remains whichever Sonnet model the deployment named in `ANTHROPIC_DEFAULT_SONNET_MODEL`.